**One astronaut, two disconnected nodes**

A research librarian at a space-history archive has Claude pull people and organizations out of hundreds of articles, then draws the result as a graph. She finds "Neil Armstrong" in one corner and "Armstrong" in another, with half the connections on each. "NASA" and "National Aeronautics and Space Administration" are split the same way.

The missing step is entity resolution, covered in the Claude Cookbook guide "Knowledge graph construction with Claude" (published March 23, 2026). Entity resolution means mapping the different written forms of one real-world thing to a single canonical name. Raw extraction returns overlapping mentions, because each document names things slightly differently. A graph built straight from those mentions is fractured, with one concept spread over disconnected nodes. She should resolve the names first and build the graph from the canonical ones.